**Where to look for what Claude remembers**

Someone who wants to find what Claude carries from one session to the next should look in a place that depends on the product. For claude.ai, that place is the settings. For Claude Code, it is the CLAUDE.md files spread throughout a codebase. Only the location differs: in each case one instance of Claude records what matters and a later instance reads it as a new conversation begins. The general term for this is written memory.